Secrets-scanning hooks and the registration of an MCP (Model Context Protocol) server both arrive during setup when SonarQube analysis is added to Claude Code through a marketplace plugin. The component that installs them is the SonarQube CLI, SonarQube's command-line interface. This is the arrangement described in the Claude marketplace listing for SonarQube Agent Plugins, which integrates SonarQube code quality and security analysis into Claude Code.